# Layers of a custom HTTP client in `anthropic` Python SDK 1.x

A customized HTTP client for the `anthropic` Python SDK is often a stack: a client object on the outside, with transports, an authentication flow and event hooks attached to it. Version 1.x moved the SDK from `httpx` to the fork `httpx2`, and each layer of that stack has to follow.

The outer layer reports its own problem. If `http_client=` receives an `httpx.Client` or `httpx.AsyncClient` from the old package, construction stops with a `TypeError`. Replacing it with an `httpx2` client removes the error, but the layers underneath may still be on the old library.

Consider a wrapper transport, a class that observes each request and forwards it to a real transport:

```python
# Half converted
class TracingTransport(httpx2.BaseTransport):
    def __init__(self):
        self._inner = httpx.HTTPTransport()

# Fully converted
class TracingTransport(httpx2.BaseTransport):
    def __init__(self):
        self._inner = httpx2.HTTPTransport()
```

The first version has the right base class and the wrong delegate, so the SDK ends up receiving `httpx.Response` objects. A subclass of `httpx.BaseTransport` therefore needs two edits, one to what it inherits from and one to what it forwards to.

Two further layers complete the stack. An `httpx.Auth` flow used on the SDK's client is re-based onto `httpx2`. Callables registered in `event_hooks` get their annotations updated to the fork's types:

```python
def log_request(request: httpx2.Request) -> None: ...
def log_response(response: httpx2.Response) -> None: ...
```

A review of the upgrade should walk inward from the argument given to `Anthropic(...)` and check the client, each transport, the auth flow and the hooks in turn.